**Q: A coworker found an MCP server URL on a forum and wants me to paste it into Claude. It's only a URL, so there's no harm in trying it, right?**

Check it first. A remote MCP (Model Context Protocol) server is an internet-hosted service that gives Claude tools, prompts and resources, and Claude can use those tools to perform tasks on your behalf. Before you add one as a Custom Connector, which is Claude's bridge to a remote MCP server, always verify that the server is authentic. Connect only to servers that come from trusted sources. The URL you enter should be supplied by the server's developer or administrator, so find out who runs this one. If you can't confirm its authenticity and its source, don't connect it.